The `mcpServers` object in `claude_desktop_config.json` is where an example MCP App server is added to Claude Desktop. This entry runs the Map example with `npx`:

```json
{
  "mcpServers": {
    "map": {
      "command": "npx",
      "args": ["-y", "@modelcontextprotocol/server-map", "--stdio"]
    }
  }
}
```

Entries for `@modelcontextprotocol/server-customer-segmentation`, `@modelcontextprotocol/server-shadertoy`, and `@modelcontextprotocol/server-sheet-music` follow the same pattern. As written, `npx` fetches the latest published version each time, so an entry kept beyond a trial should pin a version.